**Some records in our export are dated later than the moment the report ran. I assume Claude for Manufacturing just counts that source as very fresh?**

It is told to do the opposite. The plugin's shared guidance says "A timestamp from the future is not fresh, it is untrusted." If a source's created, modified or transaction dates fall after the run time, its clock is ahead or its data was seeded wrong. The guidance ranks this as a critical freshness finding. The skill names the source, gives its latest such timestamp, and states no age or "as of" for that source. One kind of future date is excluded: a due or promised date in the future is a commitment, so it does not trigger the finding.